**Why context settings need experiments on the real workload**

A developer who wants a long-running agent to drop stale tool output, summarize at a sensible moment and keep useful notes should expect several rounds of experimentation. A good division of labor depends on values such as the token thresholds that trigger each edit, and those have to be tested on the agent's own tasks. On the Claude API, the features being tuned are tool-result clearing (edit type `clear_tool_uses_20250919`), compaction (edit type `compact_20260112`) and the memory tool. The Claude Cookbook demo of March 20, 2026 enabled the edits through beta flags and picked its own thresholds only to make each effect visible.